**Tool search and `defer_loading`**

Tool search on the Claude API is a form of progressive disclosure, which means keeping context out of the prompt until the model needs it. Tools marked `defer_loading` stay out of the prompt until the model's search loads the ones it needs. The feature tends to pay off once tool definitions run past about 10,000 tokens. Deferring context can add an extra call or more tokens downstream, so an eval should show whether it helps a given agent.